**Last month I revoked a key that one of our workers used. The backup that we're loading into self-hosted Claude Managed Agents is older than that. Do I need to do anything?**

Yes, revoke it again. Environment keys, which workers authenticate with, return to their state at backup time. Because your backup predates the revocation, that key works again after the restore.

Start the restored server, connect to it, and run this from the old archive's top directory. Replace the sample values with your environment's ID in `-env` and the key's ID in `-key-id`:

```bash
echo "$ANTHROPIC_API_KEY" | ./cma-server-admin revoke-key \
  -base-url http://127.0.0.1:8400 -env env_01595EKxaaTTGwwY3kyXdtbs \
  -key-id etok_01AbCdEfGhIjKlMnOpQrStUv -key-file -
```

Repeat the command for every key that you revoked after the backup was taken, and finish before starting the sandboxes.